**`sub`: stable in one OAuth app, different in the next**

`sub` stays the same for a given Claude account within one OAuth app that uses signing in with Claude (Beta Service). Because the claim is pairwise, every other app receives a different `sub` for that account, including other apps owned by the same developer. The value is an opaque string of up to 255 ASCII characters. It is case-sensitive, and an app shouldn't parse it.